**`Organization.Users.List` and `Organization.Users.Remove` (Anthropic Go SDK)**

`client.Organization.Users.List` in the Anthropic Go SDK calls GET /v1/organizations/users with an `anthropic.OrganizationUserListParams` query and returns `*pagination.Page[anthropic.OrganizationUser]`. `client.Organization.Users.Remove` takes a context and a user ID, with no params struct. It calls DELETE /v1/organizations/users/{user_id} and returns its own response type, `*anthropic.OrganizationUserRemoveResponse`.

```go
client.Organization.Users.List(ctx context.Context, query anthropic.OrganizationUserListParams) (*pagination.Page[anthropic.OrganizationUser], error)
client.Organization.Users.Remove(ctx context.Context, userID string) (*anthropic.OrganizationUserRemoveResponse, error)
```